Some MCP (Model Context Protocol) tools require environment variables, and confirming that these are set is the check to make when the Python MCP tutorial client shows `Tool execution failed`. A timeout is a different problem with a different place to look. When the message is `Timeout error`, the setting to consider increasing is on the Python MCP SDK's `Client`, and its name is `read_timeout_seconds`.